A plugin skill in Claude Code is a skill shipped inside a plugin. Its instructions live in the plugin's `skills` folder:

```text
<plugin>/skills/<skill-name>/SKILL.md
```

The skill loads wherever that plugin is enabled. To invoke it, you type the plugin's name and the skill's name joined by a colon, in the form `/plugin-name:skill-name`.